**My MCP client asks for destination suggestions, but I want them to fit the origin the user already picked. Is there a way to tell the server?**

There is. When a Model Context Protocol resource template (a parameterized URI) has more than one parameter, your client should pass the values that are already resolved in `context.arguments` of the `completion/complete` request. The server can use them to narrow what it suggests.

Take `travel://flights/{origin}/{destination}` on a server that declares the `completions` capability. The user has chosen `JFK` as the origin and typed "Bar" for the destination, so these request params carry both:

```json
{
  "argument": { "name": "destination", "value": "Bar" },
  "context": { "arguments": { "origin": "JFK" } }
}
```

The travel server answers with `BCN` (Barcelona) and `BGI` (Barbados), two airports that both have flights from JFK.